**Tunnel stack.** In MCP tunnels on Claude Platform (research preview), this term covers cloudflared and the proxy, both running inside your own network. A request moves in this order:

1. It leaves Anthropic, encrypted.
2. cloudflared, Cloudflare's open-source tunnel connector, carries it to the proxy.
3. The proxy, Anthropic's routing component, uses the hostname to choose an upstream Model Context Protocol (MCP) server and sends the request there.